**Scope names in the Zoom Team Chat API**

Scope names in the Zoom Team Chat API are defined per operation, and they frequently use granular names. This is stated by the Team Chat reference (`references/team-chat.md`) of the partner-built Zoom plugin for Claude in the GitHub repository anthropics/knowledge-work-plugins. The reference attaches a warning to it: "Check the API Hub operation page for the exact scopes before implementation." The API Hub here is Zoom's official API Hub, whose OpenAPI document the reference mirrors.